Picture a help channel in Slack where workspace members post each question as a new top-level message. Claude Tag can open a session in a thread beneath each of those messages, though certain messages are exceptions and start none. The Claude Tag API, a beta limited to Claude Enterprise organizations, turns this behavior on when `reply_mode` is `{"type": "thread"}`, listed in claude.ai as **Start a thread session for every top-level message**. An organization might lack the mode, and a channel in which Claude hasn't yet been used can't have it.